Some agents need a second opinion from a stronger model but have no work to hand off to subagents. An agent that designs HTTP APIs by itself and only wants guidance on hard decisions is one example. Claude Managed Agents, under the `managed-agents-2026-04-01` beta header, accepts this setup without any specialist agents in `multiagent.agents`. The agent can consult and will not spawn subagents when its roster holds nothing but a single `{"type": "advisor", "model": ...}` entry.